The `external_keys` endpoints of the Admin API create and change external keys in a Claude Console organization. `POST /v1/organizations/external_keys` and `POST /v1/organizations/external_keys/{external_key_id}` are both sensitive actions, in the group that changes where data is stored or how it is protected, so they should carry an `org:admin` access token. Setting a workspace's external key is sensitive too: that is `POST /v1/organizations/workspaces` or `POST /v1/organizations/workspaces/{workspace_id}` with `external_key_id`.